The identification fields of the NCR contract, in Anthropic's claude-for-manufacturing plugin, label a nonconformance report (NCR). Required are `contract_version`, `ncr_ref`, `site`, `part_number` / `part_number_verbatim`, `found_by`, `found_at` (a timestamp with zone) and `disposition_pending`, a boolean that stays true until a disposition is decided elsewhere. Four more entries are marked "Degrades" and may be null: `part_revision`, `production_wo` / `production_wo_verbatim`, `lot_number` / `lot_number_verbatim`, which drives traceability scope, and `operation`, the routing step where the issue was found.